Where does data go when Claude pulls information out of a Mac email client through a plugin? For the Airmail plugin in the Claude marketplace, the listing gives a two-part answer. The connection to the Airmail app is made locally on the user's own Mac. Any data that AI tools retrieve, however, is processed by whichever AI provider the user has chosen. Both statements describe the bridge known as Airmail MCP.